"The SDK handles the preview flags, so this line is complete," a developer at an architecture firm writes in a pull request. The line, in TypeScript, fetches the list of floor-plan files belonging to one run of the firm's agent:

```typescript
client.beta.files.list({ scope_id: session.id });
```

The assumption holds for much of Claude Managed Agents, which is in beta. The Anthropic SDK sets `managed-agents-2026-04-01` automatically on calls under `client.beta.agents`, `client.beta.sessions` and several other namespaces. It does not hold here. Filtering a file listing by `scope_id`, the ID of a session (one run of an agent), requires that same header, and `client.beta.files` does not add it. As written, the request goes out without a header it needs. The fix is an explicit `betas` value:

```typescript
client.beta.files.list({
  scope_id: session.id,
  betas: ["managed-agents-2026-04-01"],
});
```